Get effective organization settings is enabled separately from the rest of Anthropic's Compliance API, and the enablement applies per parent organization. Having the Compliance API turned on therefore does not establish that `GET /v1/compliance/organizations/{org_uuid}/settings` is available to you. A parent organization without access to this endpoint receives 404 Not Found. When every request you send to it comes back as 404, contact your Anthropic representative.